An app that needs to know whether its user is a `'host'`, `'coHost'`, `'attendee'` or `'panelist'` reads a field named `role`, and one that needs to tell `'authorized'`, `'authenticated'` and `'unauthenticated'` users apart reads `status`. In the Zoom Apps SDK (`@zoom/appssdk`), both fields arrive in the same object, together with `screenName` and `participantId`, from a call to `getUserContext()`.

```javascript
const user = await zoomSdk.getUserContext();
// role: 'host' | 'coHost' | 'attendee' | 'panelist'
// status: 'authorized' | 'authenticated' | 'unauthenticated'
```